Cache writes on Claude Fable 5 are priced above the model's base input rate of $10 per million tokens (MTok). In prompt caching, a 5-minute cache write costs $12.50 / MTok and a 1-hour cache write costs $20 / MTok. Reading from the cache goes the other way, at $1 / MTok on Claude Fable 5. That read price is specific to this model, because cache read pricing differs across Claude models.